**Calling the federation rules list over raw HTTP, I only get 20 back. Where are the rest?**

Twenty is the default page size. In Anthropic's Admin API, the Workload Identity Federation list endpoints for service accounts, federation issuers and federation rules accept two paging parameters: `limit`, a page size from 1 to 100, and `page`, a cursor from the previous response.

A rules list response contains the page of results and the next cursor:

```json
{
  "data": [{ "id": "fdrl_...", "name": "gha-deploy", "...": "..." }],
  "next_page": "..."
}
```

Copy the `next_page` value into the `page` query parameter of your next request to fetch the following page. The names differ: the response field is `next_page` and the request parameter is `page`. Raising `limit` to 100 reduces the number of requests.